The maker of a houseplant-care app sorts failed Claude API calls by searching each error message for words like "busy" or "limit". The API already labels its errors: the JSON response has an `error` object whose `type` value goes with the HTTP status.

| Status | Error type |
| --- | --- |
| 400 | `invalid_request_error` |
| 401 | `authentication_error` |
| 402 | `billing_error` |
| 403 | `permission_error` |
| 404 | `not_found_error` |
| 409 | `conflict_error` |
| 413 | `request_too_large` |
| 429 | `rate_limit_error` |
| 500 | `api_error` |
| 504 | `timeout_error` |
| 529 | `overloaded_error` |

The app should record both the status and the type, because one doesn't always determine the other. A 4XX status missing from the table might still carry `invalid_request_error`, and `timeout_error` also appears with statuses besides 504, such as a 500.